A trip-planner developer reads `event.delta.text` for every streamed piece and wonders where Claude's reasoning about the itinerary can be found.

In a Claude API Python SDK stream, incremental content arrives in `content_block_delta` events, and the field to read depends on the kind of delta (the new piece of content). When `event.delta.type` is `"thinking_delta"`, the content is in `event.delta.thinking`. When it is `"text_delta"`, the content is in `event.delta.text`. The code checks the type first:

```python
with client.messages.stream(
    model="claude-opus-5-6",
    max_tokens=64000,
    thinking={"type": "adaptive", "display": "summarized"},
    messages=[{"role": "user", "content": "Plan three days in Lisbon"}]
) as stream:
    for event in stream:
        if event.type == "content_block_delta":
            if event.delta.type == "thinking_delta":
                print(event.delta.thinking, end="", flush=True)
            elif event.delta.type == "text_delta":
                print(event.delta.text, end="", flush=True)
```

On Claude Opus 5.6, `"display": "summarized"` is needed for readable thinking text, because the default leaves it empty.